Before launching a tabletop-catalog importer for a furniture retailer, a developer works through a cost checklist. One item reads "reuse repeated prompt content for the second-opinion model," and she searches for the switch without finding one.

No switch exists. With Claude Managed Agents (beta), prompt caching on the advisor's side of a consultation happens automatically. The advisor is a model the session's primary thread consults mid-turn, and its enabled setting has exactly two fields, `type` and `model`. There is no `caching` field, unlike the advisor server tool on the Messages API, which is configured differently. In the Python SDK:

```python
agent = client.beta.agents.create(
    name="Catalog importer",
    model="claude-sonnet-5",
    system="You import product catalogs. Consult the advisor before changing the schema.",
    multiagent={
        "type": "multiagent_20261001",
        "advisor": {"type": "enabled", "model": "claude-opus-5-6"},
    },
)
```

She can cross the item off. Advisor models are not available on Amazon Bedrock.